**How Zoom Contact Center classic scope names signal access**

An OAuth scope is a named permission that an app requests, and each of Zoom's classic scopes is associated with a list of APIs. The Zoom plugin for Claude, in the `partner-built/zoom-plugin` folder of `anthropics/knowledge-work-plugins`, catalogs these in its classic OAuth scopes reference. Most Contact Center names there follow the shape resource, action, `admin`, but the pattern has variations.

Engagements show the ordinary read and write pair. `contact_center_engagement:read:admin` covers two APIs: polling an engagement recording's status and getting an engagement's survey. `contact_center_engagement:write:admin` covers three: controlling an engagement's recording, updating an engagement and starting an engagement.

Notes break the suffix habit. Reading uses `contact_center_note:read:admin`, which covers listing notes, getting a note and listing engagement notes. The scope for updating a note is `contact_center_note:write`, with no `:admin` at the end.

Outbound campaigns divide access four ways instead of two. `contact_center_outbound_campaign:read:admin` lists and gets campaigns. `contact_center_outbound_campaign:write:admin` creates a campaign and updates a campaign's status. Updating the campaign itself belongs to `contact_center_outbound_campaign:update:admin`, and deleting one belongs to `contact_center_outbound_campaign:delete:admin`. For campaigns, then, the word "write" does not include the update or delete APIs.

Operation logs are the narrowest case. `contact_center_operation_logs:read:admin` is described as "Read permission for Operation logs" and is associated with a single API, List operation logs.